**Bun auto-install for scripts in Agent Skills**

Bun's auto-install fetches missing packages at runtime and caches them globally, so a Bun script in an Agent Skill's `scripts/` directory needs no `package.json` or `node_modules`. TypeScript works natively, and versions are pinned in the import path. Auto-install is disabled if a `node_modules` directory exists anywhere up the directory tree, in which case Bun falls back to standard Node.js resolution.

```typescript
import * as cheerio from "cheerio@1.0.0";
```

```bash
bun run scripts/extract.ts
```